A small video-captioning shop runs its agent's tools on an office machine that gets switched off at night. The developer has drafted a wrapper that checks whether the machine is up before submitting a job, on the assumption that the request would otherwise error out.

Claude Managed Agents (beta) makes that guard unnecessary. A `self_hosted` environment acts as a work queue: each session that targets it is enqueued, and the environment worker, the process on the shop's own machine that runs tool calls, claims it from there. When no worker is connected, the session does not fail. It remains queued until a worker claims it. To see whether a worker is listening, the developer can read the queue stats with the Python SDK, where a count of at least 1 means connected:

```python
stats = client.beta.environments.work.stats(environment_id)
print(f"workers_polling={stats.workers_polling}")
```